"Recurring compliance / digest scan" is one of seven archetypes, or starter agent patterns, in the examples bank of Anthropic's launch-your-agent skill for Claude Managed Agents. It is a scheduled sweep, such as a weekly compliance scan, nightly data sync or daily digest, that runs and files its report without anyone present. The pattern traces to the scheduled-deployments docs and the launch blog. Its next directions are a limited-networking allowlist, webhook notifications, and outcome grading per run.